"SyntaxError: redeclaration" in a Zoom App points to a line like this one:

```javascript
let zoomSdk = ...
```

Zoom's browser rejects it because the Zoom Apps SDK, when loaded from its CDN script, has already defined `window.zoomSdk` as a global. Writing `let sdk = window.zoomSdk` avoids the clash, and so does importing the SDK through NPM. The `zoom-apps-sdk` skill in the partner-built Zoom plugin for Claude names this problem the global variable conflict and ranks it as the #1 gotcha.